**Apart from redirects, what gets a Managed Agents webhook endpoint switched off automatically?**

Two more cases apply to Claude Managed Agents webhooks (beta), each recorded in the endpoint's `disabled_reason`.

The first is immediate. If the URL resolves to a non-public IP address when Anthropic connects, the endpoint is disabled with `auto-disabled: endpoint URL resolved to an invalid address`.

The second builds over time. Deliveries that fail continuously for a sustained period produce `auto-disabled after sustained delivery failures`. The trigger is how long the endpoint has been failing without interruption, and the number of failed deliveries isn't what counts. A single `2xx` response resets the window, so one event that fails intermittently can't disable the endpoint.